**Q: Every organization list call I've used so far in the Anthropic Python SDK gave me a `SyncPageCursor`. I take it listing webhooks does too? And how do I delete one?**

Webhooks are an exception. The beta method `client.beta.organization.webhooks.list(**params)` sends GET /v1/organizations/webhooks and returns a `SyncPage[BetaOrganizationWebhookEndpoint]`. The connector and telemetry destination list methods return `SyncPageCursor`, so code written around that type name should not assume it here.

For deletion, call `client.beta.organization.webhooks.delete(webhook_endpoint_id)`. It sends DELETE /v1/organizations/webhooks/{webhook_endpoint_id} and returns a `BetaDeletedOrganizationWebhookEndpoint`.

```python
# client is your Anthropic Python SDK client
endpoints = client.beta.organization.webhooks.list()

deleted = client.beta.organization.webhooks.delete(webhook_endpoint_id)
```

The endpoint's ID, `webhook_endpoint_id`, is the only argument that `delete` accepts.